A small law office drafts long commercial leases with claude-opus-5-5 on the Claude API. One draft stops partway through the clauses because Claude refuses to continue, and the developer's script throws the partial lease away.

If the request enables Resumable Messages, a beta feature with the header `resumption-2026-10-08`, another model might be able to take over the refused turn. The handoff is not guaranteed. The field `stop_details.resumption` in the refused response says whether it is possible, and the type `available_on_other_model` comes with a resumption token to send on the retry.

The office's older retry code used a fallback credit token, which earns credit when a refused request is retried on another model. With Resumable Messages enabled, the resumption token replaces that token and gives the same credit, so the code should send `resumption.token` instead.